**`createStream()` ignores a per-request `'transporter'`**

`createStream()` in the Claude API PHP SDK takes its per-request HTTP client from `'streamingTransporter'`; a `'transporter'` key in that request's `requestOptions:` is ignored. The Guzzle client passed there must include `'stream' => true`. Without that flag, nothing arrives until the whole response has, and the timeout applies to the entire stream instead of only the wait for the response to start.

```php
use GuzzleHttp\Client as GuzzleClient;

$requestOptions = [
    'streamingTransporter' => new GuzzleClient(['timeout' => 5.0, 'stream' => true]),
];
```

Pass the array as `requestOptions: $requestOptions` on the call.